Explaining the same research to Claude again and again, keeping up with newly published papers, and judging whether a fresh model release helps with one's own work are three recurring chores for scientists. A workspace that holds the research context handles the first, a weekly reporting agent that finds new papers in the field handles the second, and a five-task benchmark handles the third. Learners construct all three in AI Fluency for Scientists, a Claude Academy course in beta.